When a shell command is rewritten into one that is sandbox-excluded, it can run outside the sandbox in the Claude Agent SDK for TypeScript from version 0.3.328 on. That release made the rewritten command's own permission check the one that determines sandboxing. It left `canUseTool` as it was; the new behavior applies to rewrites made by a `PermissionRequest` hook.